**Q: Retrieval numbers for summary indexing + re-ranking in the Claude RAG cookbook? Precision, recall, F1, MRR.**

The recorded run in the July 2024 Claude Cookbook guide "Retrieval augmented generation" printed these averages for Level 3 (summary indexing plus re-ranking with Claude):

- Average precision: 0.4367
- Average recall: 0.6933
- Average F1: 0.5359
- Average Mean Reciprocal Rank (MRR): 0.865

For comparison, the basic RAG pipeline scored 0.43 precision, 0.66 recall, 0.52 F1 and 0.74 MRR, so MRR showed the largest gain of the four. These figures came from a run with Claude 3 Haiku generating and Claude 3.5 Sonnet judging. A re-run on current models will produce different absolute values.